**Where Cowork desktop app usage is reported**

When a member of a Claude Team organization works in the Cowork desktop app, that activity is not always filed under Cowork. If the member has access to the new unified Claude experience, which combines chat and Cowork, desktop app use is counted together with their chats and their cloud sessions. An admin looking for any of these three in the organization's reports finds them on one line, Chat and Cowork unified.